**Post-incident review (illustrative): a new-install pattern applied to a live MCP tunnel**

**Background.** A team ran a Claude Enterprise MCP tunnel with Helm, Argo CD and the chart's egress policy, the `networkPolicy` block that belongs in `values.yaml` only when that policy is used. They needed to move connections to Anthropic onto an HTTP forward proxy.

**What was committed.** The proxy address was merged correctly under the existing keys:

```yaml
setup:
  extraEnv:
    - {name: HTTPS_PROXY, value: "http://proxy.example.corp:3128"}
tunnel:
  client:
    extraEnv:
      - {name: HTTPS_PROXY, value: "http://proxy.example.corp:3128"}
```

The same commit set `anthropic: {port: 3128, cidrs: [10.20.0.15/32]}` under `networkPolicy.egress`, and the old pods lost their connections.

**Contributing factors.**

1. Giving `anthropic` the proxy's port and IP ranges is the pattern for a new install. On a running stack, a changed value can cut the old pods' connections.
2. Automated sync was on. For a running stack, it should be off until the result is verified.

**Corrected change.** `anthropic` keeps its current value until a second egress policy change, and the proxy is allowed under `mcpServers`:

```yaml
networkPolicy:
  egress:
    enabled: true
    # anthropic: existing value stays as it is
    mcpServers:
      - {cidr: 10.20.0.15/32, port: 3128}   # forward proxy
      - {labels: {app: docs-mcp}, namespace: docs, port: 8080}
      - {cidr: 10.0.12.7/32, port: 9000}
```

**Near miss.** The first draft of the fix listed only the proxy. The release lives in `docs` beside `docs-mcp`, which had relied on the default rule allowing pods in the release's namespace. Any first `mcpServers` entry ends that rule, so all of the team's MCP servers had to be listed.